**Q: Am I right that the audit in the Design plugin's design-system skill from Anthropic is meant to count hex colors that people hardcoded?**

You are. The skill's audit template has a token coverage table that sets the defined design tokens (atomic values that define the visual language) against the hardcoded values found. For colors it counts instances of hardcoded hex, for spacing it counts arbitrary values, and for typography it counts custom fonts or sizes.

A separate component completeness table rates each component on its states, variants and docs, with a score out of 10. The template's sample rows give Button 8/10 and Input 5/10. You start the audit with `/design-system audit`.